Validation on the second model works as it does for any other request when your code retries a Claude refusal. Having been accepted and then declined with `stop_reason: "refusal"` by a first model earns the request no exemption. If the retry goes from `claude-haiku-5-5` to `claude-sonnet-5-5`, the settings in the request have to fit Claude Sonnet 5.5, so check them as part of writing the retry.